HTTP `413` returned by an AI security server is counted as a failure by Inference hooks, the Claude Enterprise verdict feature. With **Send file content** on for the beta file checks, a server that rejects large request bodies can have its circuit breaker tripped by repeated large uploads. Prompts and files then either fail or pass uninspected, as **Failure handling** dictates. The fix is to make the server accept the full request size. Where that isn't possible, reduce **Largest file size (MB)** until file frames fit within the server's limit.